**Q: Where does the TRES wallet upload skill get its list of valid networks? Is it baked into the skill file?**

It comes live from the TRES MCP schema. In Step OC-3, the tres-wallets-upload skill of the TRES Finance plugin for Claude Code tells Claude to always fetch the values of the `ParentPlatform` enum and never to hardcode them. The call goes through the TRES MCP introspect tool:

```graphql
# Via TRES MCP introspect tool:
introspect("ParentPlatform")
```

The result is the full set of valid enum values. The skill uses that set in two places: to fill the network dropdown and to validate the wallets being onboarded.